**claude-opus-5-6 keeps all earlier thinking by default, so adding clear_thinking_20251015 with no keep shouldn't change anything. Correct?**

No, it changes the behavior. `clear_thinking_20251015` is the thinking block clearing strategy in the Claude API's context editing beta (header `context-management-2025-06-27`). The per-model default, which for Claude Opus 4.5 and later is to keep all prior thinking, applies only to requests that leave this strategy out. Once the strategy is present without `keep`, the request gets `{"type": "thinking_turns", "value": 1}`. That value applies on every model, even those that would otherwise retain all thinking. To include the strategy on `claude-opus-5-6` and still preserve every thinking block, set `"keep": "all"` explicitly.